**I'm tired of typing my Managed Agents event handlers as `any`. What are the real TypeScript type names for tool calls and session events?**

They all live under `Anthropic.Beta.Sessions` in `@anthropic-ai/sdk`, since Claude Managed Agents is a beta feature. A tool call arrives as one of three event types: a custom tool call, an agent tool call or an MCP tool call. A union covers them:

```typescript
type ToolCall =
  | Anthropic.Beta.Sessions.BetaManagedAgentsAgentCustomToolUseEvent
  | Anthropic.Beta.Sessions.BetaManagedAgentsAgentToolUseEvent
  | Anthropic.Beta.Sessions.BetaManagedAgentsAgentMCPToolUseEvent;
```

Two more types cover the two directions of traffic. An event that you send to the session is an `Anthropic.Beta.Sessions.BetaManagedAgentsEventParams`, and an event that you read from the stream is an `Anthropic.Beta.Sessions.BetaManagedAgentsStreamSessionEvents`. Note the capitalized `MCP` in the third tool call type.